**Q: I was told every single Cowork and Claude Code session on an employee's machine now lands in our audit trail through the Compliance API. Right?**

Not quite. Anthropic's wording is that Cowork and Claude Code sessions on users' machines "can now be part of your audit process, with some exceptions." The Compliance API returns transcripts of those sessions, and compliance teams can use the transcripts in their audits, but Anthropic does not claim that coverage is total. Two more conditions apply: the capability is in beta, and it is for Enterprise organizations. Anthropic announced it on August 11, 2026.